**Viewing versus changing: the account-level EFS actions sorted by effect**

On Claude Platform on AWS, setup of Enterprise Frontier Safeguards (EFS, in beta) relies on `aws-external-anthropic` IAM actions. Eight of them deal with things that already exist in your organization: storage destinations (the buckets that you have connected), Anthropic's approvals, the policy for new workspaces, and the Compliance API setting. The table separates those that show information from those that alter it. A custom policy for EFS setup allows all of them on `Resource: "*"`.

| Subject | Action that shows it | Action that changes it |
| --- | --- | --- |
| One storage destination | `GetAccountExternalStorage` | `UpdateAccountExternalStorage` (display name), `DeregisterAccountExternalStorage` (deletion) |
| All storage destinations | `ListAccountExternalStorages` | |
| What Anthropic has approved for the organization | `GetAccountPrograms` | |
| Policy for new workspaces | `GetAccountWorkspacePolicy` | `UpdateAccountWorkspacePolicy` |
| Compliance API setting | | `UpdateComplianceSettings` |

Two entries are narrower than their names suggest. The update action for a storage destination changes its display name. The deregister action removes the destination and leaves the S3 bucket itself in place.

These eight are not the whole policy. Connecting and testing storage, workspace actions and key actions are needed as well. If you would rather not assemble the storage permission yourself, the `AnthropicFullAccess` policy includes it, and it also includes the two AWS STS actions that the signed-in principal requires, `sts:GetWebIdentityToken` and `sts:TagGetWebIdentityToken`. With a hand-written policy, nothing from `AnthropicFullAccess` carries over, so grant the storage actions and both STS actions yourself.